**Q: I can't find the passkey that unlocks my saved logins in Claude. Am I locked out of those websites?**

Your accounts on those sites aren't affected. Check your other devices first, or select "Use your phone" and scan the code. If the passkey is really gone, select "Start over" on the sign-in card or in your saved logins. That deletes the logins locked with that passkey, and it can't be undone. Claude may stay signed in to sites where it's already signed in. If the device is missing too, log it out in Settings > Account, because it may still be able to use your logins. Saved logins are in beta, rolling out gradually on Pro, Max, and Ultra plans in the US.